embedding-status is a skill in the Telnyx AI plugin, which appears in the Claude marketplace on claude.com. Its job is to explain the status of a Telnyx knowledge base embedding task that already exists, and that includes tasks that ended in partial success. After explaining the status, embedding-status recommends the next diagnostic check to make. It does so without starting another task.